**Two limits: 30 seconds per try, 3 minutes overall. How?**

*Anthropic Go SDK, `client.Messages.New()`.*

Use a different mechanism for each. The overall budget goes on the context. A context timeout spans the entire request, all retries included, and its clock keeps running when the SDK retries instead of starting over. The per-try limit is a request option, `option.WithRequestTimeout()`, which sets a timeout for each retry.

```go
ctx, cancel := context.WithTimeout(context.Background(), 3*time.Minute)
defer cancel()

message, err := client.Messages.New(
	ctx,
	anthropic.MessageNewParams{
		MaxTokens: 1024,
		Messages: []anthropic.MessageParam{
			anthropic.NewUserMessage(anthropic.NewTextBlock("Explain Go channels briefly.")),
		},
		Model: anthropic.ModelClaudeOpus5_6,
	},
	option.WithRequestTimeout(30*time.Second),
)
```

Here each attempt at the Claude API call gets up to 30 seconds, while the 3 minutes on `ctx` bound all attempts together.